**Extending an agent's token allowance costs a cache match**

A user reviewing a refactor plan from Claude Sonnet 5.6 asks the agent to cover two more modules, and the original allowance no longer fits. The Claude Messages API lets the next request carry a larger figure. One side effect is worth planning for: cached prompt entries written with the old figure won't be matched, since the allowance forms part of the rendered prompt. The field to update is `task_budget` inside top-level `output_config` (`taskBudget` in `outputConfig` for Java and PHP, `TaskBudget` in `OutputConfig` for C# and Go). It is a beta feature behind the `task-budgets-2026-03-13` header.

```json
{"output_config": {"task_budget": {"type": "tokens", "total": 100000}}}
```